Somewhere among the forms he can access in Jotform, a property manager named Idris has a tenant satisfaction questionnaire whose title he only half remembers. He wants to track it down, look it over without altering anything, and then send it to residents.

Jotform's Survey Builder plugin for Claude splits this into three steps. First, `find-surveys` browses or finds survey forms, which helps him locate the right one. Next, `show-survey` previews the single survey he selected, and it does so without changes. The preview step is not where the address for residents comes from, though: the description of `show-survey` says "Use share-survey for its live link." Idris finishes with `share-survey`, which shares the checked respondent link.